Sofia's panel shows its headings in Claude, yet the button does nothing and no data arrives. Her page pulls a script from `unpkg.com`, and the URL is correct.

The panel is an MCP App, interactive UI that a host renders in a sandboxed frame. By default that frame only runs scripts that are inline or from its own origin, so the import of `App`, the MCP Apps SDK's browser client, is blocked. The fix is to list the origin in `resourceDomains` under the UI resource's `csp` setting. In this JavaScript, `DICE_UI` is the `ui://` URI and `DICE_HTML` is the markup:

```js
registerAppResource(server, 'Dice view', DICE_UI, { description: 'Interactive view for roll_dice' }, async () => ({
  contents: [{
    uri: DICE_UI,
    mimeType: RESOURCE_MIME_TYPE,
    text: DICE_HTML,
    _meta: { ui: { csp: { resourceDomains: ['https://unpkg.com'] } } },
  }],
}));
```

For production, she should serve the client script from her own origin, or bundle it into the HTML, and list only that origin in `resourceDomains`.